**Did I misconfigure something? I asked Claude Opus 5.6 for the weather and time in San Francisco, and it chatted first instead of going straight to my tool.**

Nothing is wrong with your setup. In the Claude Messages API, Claude Opus 5.6 and other Claude models often say what they're about to do before they call a tool. For that prompt, the response might open with a `text` block reading "I'll help you check the current weather and time in San Francisco." and then continue with the `tool_use` block that holds the actual call.

Those remarks help users follow what Claude is doing and make the exchange feel conversational. The phrasing can differ from one response to the next, though. Handle the remark as you would any other assistant-generated text, and keep your logic independent of its wording or format.